**Telling the Claude API which text to keep ready**

Marcus writes software for a museum's audio-guide team. Curators ask questions about a long exhibition catalogue, and he wants that catalogue stored for reuse, but he is unsure where to flag it in the request.

Prompt caching handles this, and the Claude Cookbook's speculative prompt caching example (May 15, 2025) shows the placement in Python. The large context goes into a `"type": "text"` content block of a user message, and that same block carries `"cache_control": {"type": "ephemeral"}`:

```python
initial_message = {
    "role": "user",
    "content": [
        {
            "type": "text",
            "text": catalogue_text,
            "cache_control": {"type": "ephemeral"},
        }
    ],
}
```

In the speculative pattern, Marcus sends this message once while a curator is typing, which warms the cache, and then reuses it when the actual question is submitted.